Letting employees solve their own workflows with a general-purpose agentic tool was the goal behind Cyera's AI decision. Other tools existed but had little for business users, Claude Code had started to leak into non-R&D teams that were requesting it, and technical teams already used Claude heavily. For those reasons, according to Cyera's VP of AI Steve Klementowski, rolling Claude out company-wide was the choice that made the most sense.